Five separate admin credentials sit in the secrets store of a craft brewery group, one for each of its Claude organizations. The developer who maintains the group's provisioning job loops over all five and would rather hold one.

Centralized Management fits this setup. It left beta on December 8, 2026, and it allowed Admin API keys that work across all of a parent organization's organizations. Two conditions apply: the parent organization must be enrolled in Centralized Management, and it must include a Claude Enterprise organization. Once both hold, the developer creates the key at admin.claude.com.

The place of creation matters. New Admin API keys from claude.ai and the Claude Console cover one organization, so they can't replace the loop. The five existing keys keep their access, so the job continues to run while the switch is prepared.